During a review at a company that makes a code-learning platform, a colleague notices that the draft admin access for a GitHub Actions workflow ends in an asterisk. The author added it so that any branch could run the job.

For a Claude Workload Identity Federation rule with the `org:admin` scope, that shortcut is dangerous. The rule's `subject_prefix` is compared as an exact match unless it ends in `*`. The two forms look like this:

```
repo:my-org/my-repo:ref:refs/heads/main
repo:my-org/my-repo:*
```

The first pins the subject to a protected branch and matches one exact workload identity, which is what an `org:admin` rule should do. The second also matches `pull_request` runs, including those triggered from forks. Under that pattern, anyone able to open a pull request against the repository can mint an `org:admin` token, which grants access to the entire organization. The reviewer asks for the pinned form.